**Q: Is there a `platform` or `provider` flag I pass to the PHP client to send Claude requests through AWS, Google Cloud or Microsoft?**

The Anthropic PHP SDK handles this through class choice: each cloud platform has its own client class, and you instantiate the one that matches where you access Claude.

| Where you access Claude | Class |
|---|---|
| Microsoft Foundry | `Anthropic\Foundry\Client` |
| Claude Platform on AWS (client in beta) | `Anthropic\Aws\Client` |
| Amazon Bedrock (`bedrock-mantle`) | `Anthropic\Bedrock\MantleClient` |
| Amazon Bedrock (`bedrock-runtime`) | `Anthropic\Bedrock\Client` |
| Claude Models on Google Cloud (Google managed) | `Anthropic\Vertex\Client` |
| Claude Models on Google Cloud (Anthropic managed; client in beta) | `Anthropic\GoogleCloud\Client` |

Google Cloud and Amazon Bedrock each have two classes, so confirm which offering you use before picking one. Five of the six classes share the short name `Client` and differ only by namespace.